A 5000-pixel-wide screenshot fits within the API's limit when it is a single image in Claude Code, but not when more than 20 images are in context. The longest edge may reach 8000 pixels in the first case and only 3000 pixels in the second. Going over the lower figure is what Claude Code's `dimension limit for many-image requests` message refers to.